The vendor-ai-review skill in Anthropic's claude-for-legal repository opens its list of core terms with two about customer data. Under "Training on our data", Claude checks whether the vendor uses the customer's inputs to train, fine-tune or improve models, whether the contract has an explicit opt-out or prohibition, and whether training is opt-in or opt-out by default. Under "Confidentiality of inputs", it checks whether prompts, documents and data are confidential and looks for "quality review" or human-review carveouts that would let vendor staff read inputs.